**Draft PRs don't start my Claude Code scheduled task. How do I get it to run once the draft is finished?**

Change the event on the trigger. By default, a Claude Code cloud scheduled task (in research preview) with a GitHub trigger doesn't start a session when a draft pull request is opened or updated, and those skipped events don't show up in the task's **History** list.

To have a session start at the moment a draft is marked ready, set the trigger's event to **Ready for review** or **All pull request events**. On the web, go to claude.ai/code/routines, click the task, open the menu next to its name, select **Edit**, choose the event on the GitHub trigger, and click **Save changes**.